The `cold-start-interview` skill of the claude-for-legal law-student plugin includes a review step before the practice profile, the student's configuration file, is written. Claude is told to list every question that was skipped or answered with a placeholder, then say: "Before I write your practice profile, here's what's still open: [list]. Want to fill any of these now, or leave them as placeholders?" It waits for the reply. The skill says never to write a profile with silent gaps.